A developer adding an install consent dialog to a Model Context Protocol (MCP) client may look for a reference implementation tied to the proposal behind that requirement. None is listed: the entry is marked N/A. The proposal is SEP-1024, "MCP Client Security Requirements for Local Server Installation," a Final, Standards Track document created 2025-07-22 that covers clients supporting one-click configuration of local MCP servers. Protocol changes made after finalization do not appear in it, so the developer should check the current specification and its changelog.